A chat app's settings screen has a model picker, filled by a helper whose parameter is declared as `ModelInfo`. While upgrading to the Claude SDK for API version `2026-10-21`, the developer moved the listing call to `client.beta.models` in order to keep sending beta headers. The helper's declared type now names something different from what the call returns.

The two namespaces return different types. Methods on `client.beta.models` return `BetaModelInfo`, while the non-beta Models methods return `ModelInfo`. In the Ruby SDK the full names are `Anthropic::Beta::BetaModelInfo` and `Anthropic::ModelInfo`.

The developer updates the helper to accept `BetaModelInfo` for results of the beta call. Going back to `client.models` would restore `ModelInfo`, but those methods no longer take `betas` in this version, so that works only for calls that need no beta header.